Twenty-four tools span ten areas of a Shopify store in one Claude marketplace listing: products, collections, orders, customers, inventory, discounts, analytics, images, shop information and GraphQL. Six of the tool names use underscores, such as `search_products`, while the other eighteen use hyphens, such as `create-discount`. This tool set belongs to the Shopify plugin for Claude.